**A 400x300 crop, an upload and a photo review**

A crop to 400x300, combined with face detection and auto quality and delivered as a transformation URL, is one thing a user might request from Claude. Getting optimization suggestions from an analysis of a product photo is another, and so is sending an image to the user's own Cloudinary account. All three appear as example requests in the marketplace listing for the Cloudinary plugin for Claude.